`getRequestID()` returns the Claude API request ID from an SDK error in PHP. Other Anthropic SDKs spell the equivalent accessor their own way:

- Python and Ruby: `request_id`
- TypeScript: `requestID`
- C# and Go: `RequestID`
- Java: `requestId()`
- Rust: `request_id()`

These names are for the case where the API returned an error response. For a request that succeeded, the ID is read from the response.